After a long stretch away from software, a returning developer asks a colleague what changed in agent building while she was gone. Her colleague points to the short recap in Anthropic's January 22, 2026 article "Building agents with Agent Skills: Equipping agents for specialized work," which named three developments since late 2024.

First, Anthropic said MCP had become the standard for agent connectivity, with rapid adoption from industry leaders and the developer community. MCP servers connect an agent to external tools and data. Second, Claude Code had launched as a general-purpose coding agent. Third, Anthropic had launched the Claude Agent SDK, which the article said provides a production-ready agent out of the box. The recap opened the article's case for Agent Skills, folders that package domain expertise for agents.